When Claude Code refuses to add a plugin marketplace and the message begins `The name '<name>' is reserved for official Anthropic marketplaces`, the cause is the marketplace's name. This refusal can follow a clean run of `claude plugin validate`, since validation accepts these names and the rejection occurs at the add step. The names that trigger it are the exact official marketplace names, and `claude-plugins-official` is an example.